# Questions and Answers on Customizing Claude Code

*How many ways are there to give Claude Code instructions?*
Seven, according to Anthropic's article "Steering Claude Code: when to use CLAUDE.md, skills, hooks, and subagents," published June 18, 2026. They are hooks, skills, rules, subagents, output styles, CLAUDE.md files, and appending the system prompt.

*What separates one from another?*
Each determines the moment an instruction enters context, the authority it carries, and its compaction behavior, which is whether it persists through long sessions. Anthropic frames the choice among them as a trade between context cost and authority.

*Do these methods set how capable Claude is?*
Anthropic assigns that to separate controls. The seven methods influence behavior, while two dials, the selected model and the effort level, govern how capable Claude is and how hard it works.

*What is a good way to change only tone or response length?*
Append the system prompt. The addition is passed as a CLI flag at session start, and Anthropic suggests it for tone, response length and formatting preferences. It is never compacted, but it applies only to that invocation. Its context cost is moderate, because it is cached after the first request in a session.

*Is there a ready-made example of a skill?*
Claude Code includes `/code-review`, invoked as a slash command. A skill is a folder of instructions, scripts and resources loaded dynamically, and this one defines a playbook so that each review follows the same structured approach. It reviews the current diff and reports what it finds without editing any files.